**Q: YouTrack plugin for Claude: which tools look up and read issues?**

Five of the tools in the YouTrack plugin for Claude deal with finding and reading issues:

- `search_issues`
- `get_issue`
- `get_issue_comments`
- `get_issue_fields_schema`
- `get_saved_issue_searches`

As their names indicate, `search_issues` handles searching and `get_issue` retrieves an issue. The comments on an issue come from `get_issue_comments`, the schema of issue fields from `get_issue_fields_schema`, and saved issue searches from `get_saved_issue_searches`. Finding and summarizing issues is one of the capabilities named on the plugin's listing in the Claude marketplace.